Checking live forecasts and current conditions for any location without leaving a Claude conversation is the job of one plugin in the Claude marketplace. Its interactive widgets cover four subjects: weather, air quality, pollen and wildfire risk. The listing carries the title Tomorrow.io Weather MCP App, and its descriptive text refers to the same product by a second name, Tomorrow.io Weather Widgets.